**Does the Tines 3B connector give Claude blanket admin access to the whole tenant?**

No. Each person signs in to the Tines 3B connector with their own 3B account over OAuth, and Claude then acts with that person's permissions. Its reach extends across the spaces that the signed-in user can access in Tines 3B. If your account can open only certain spaces, those are the spaces Claude works in on your behalf, and what it may do there follows what your own 3B account is allowed to do.